**Running CVP workloads on Vertex, Bedrock and Azure. Which credential types are out?**

Anthropic's Cyber Verification Program (CVP) names the forbidden credentials per cloud platform:

- **Google Vertex:** downloaded service account JSON key files.
- **Amazon Bedrock (AWS):** IAM user access key pairs, meaning an access key ID and secret access key.
- **Azure AI Foundry (Microsoft Azure):** API keys, and exported service principal client secrets or certificates.

Bedrock has one exception: short-term Bedrock API keys that expire within 12 hours or the length of the Bedrock session, whichever is shorter. On each platform, Approved Users and workloads must use short-lived credentials issued and managed by its native identity service. These rules apply to Red Team Access, and Defense Access customers must meet them by December 15, 2026.